A physician's letter supporting an authorization request cites one study by its identifier, and the plan's medical director wants to see who could enroll in it and what it measured. A broad search is unnecessary because the study is already identified. The tool for a single known study is `trials_details`, part of the Clinical Trials MCP connector listed in the Healthcare MCP Tool Reference of Anthropic's Prior Authorization Review Skill, in the `anthropics/healthcare` repository.

`trials_details` takes a trial's NCT ID, the identifier for a specific trial, and retrieves comprehensive details for it. Those details include eligibility criteria, outcomes, study design and contact information. The medical director's two questions map to the eligibility criteria and the outcomes. The connector's other tool, `trials_search`, is the one that finds trials on ClinicalTrials.gov by condition, intervention, sponsor, location, status or phase.